**Does the default workspace need special handling when I chart Claude Console spend by workspace?**

No special case is needed. In the Usage and Cost Analytics API (beta), a Claude Console organization's default workspace has a `wrkspc_` ID of its own, and its rows carry that ID in `workspace_id` just as other workspaces' rows do. The same ID works in the `workspace_ids[]` filter. Code written for the legacy Usage and Cost API, where the default workspace appeared as `workspace_id: null`, should lose that branch.

To label the chart, you need to know which ID is the default one. Pass any ID you don't recognize to Get Workspace; the default workspace responds with `"name": "Default"`.